**Side by side: the two places where a Claude async tool loop sits still**

While a background call runs, Claude can wait by calling the `wait` tool or by ending its turn, possibly after a sentence saying that the work is under way. Anthropic's Python tutorial loop, which uses `claude-opus-5-6` on the Messages API, handles each path separately, and a loop for async tools needs both.

| | Claude calls only `wait` | Claude ends its turn |
| --- | --- | --- |
| Loop's action while a call runs | Holds the wait call, leaving it unanswered | Keeps going and waits for a running call |
| Tutorial's limit | `MAX_WAIT_SECONDS = 600`, or a smaller `timeout_seconds` in the call's input | `MAX_IDLE_SECONDS = 1800` |
| A call finishes in time | Answers the wait call and sends the late results in the same message | Sends the late results |
| The limit passes | Answers the wait call | Ends |
| The user sends a message | Should stop waiting | Should stop waiting |

The application picks both limits; 600 and 1800 seconds are only the tutorial's values. The right-hand limit deserves care, because the loop ends when it passes and the cleanup then stops the work. Set it longer than the slowest tool takes. A 45-minute tool doesn't fit within 1800 seconds.

The bottom row describes a change that the tutorial program leaves to the developer, since it sends a single user message. An interactive version interrupts the wait in both columns. It also has to protect the new text: the tutorial's results helper rebuilds the last `user` message from tool results only. Store the text apart from the results, have the helper construct every `user` message, and place the text after the results.